**Rate limiting for MCP progress notifications**

Rate limiting is recommended for progress notifications in the Model Context Protocol (MCP), version 2026-07-28. Both parties, the client and the server, SHOULD implement it, and its stated purpose is to prevent flooding. Progress notifications are the `notifications/progress` messages that a server may send to report the status of a long-running request issued by the client.